**Keeping fetched pages from filling an agent's context**

Agents that read many pages bring page content into their context with each fetch. Claude Managed Agents (beta header `managed-agents-2026-04-01`) lets a developer bound that amount on the `web_fetch` entry of the agent toolset's `configs`. The field is `max_content_tokens`, and its value has to be a positive integer, which rules out zero, negative numbers and fractions. A Python SDK entry:

```python
{"name": "web_fetch", "max_content_tokens": 20_000}
```

In the Claude Console, the field is set in the **Raw** view of the agent's configuration.